**Claude in Chrome and Claude Code permission checks**

Claude in Chrome changed how its browser actions were approved in Claude Code 2.1.251, dated August 28, 2026. From that version, browser actions always passed through Claude Code's permission checks. The rule extended to sessions with telemetry disabled, which until then had relied on the Chrome extension's own prompts rather than on the checks in Claude Code.